**Q: I'm a grad student using Claude through my university, and something isn't working. I assumed I'd just contact Anthropic's support team myself. Is that how it goes?**

Not for individual users of Claude for Education. Anthropic Support directly assists the Primary Owners and Owners of a university's account. As a student, you have two paths. The first is self-service through the Claude Help Center at support.claude.com. The second is escalating your question through your university's support channels. The same two paths apply to faculty and other individual users. Owners and Primary Owners can find their own support options in the Help Center article "How to get support."